"Data staleness", as Anthropic defines it in the June 3, 2026 article "How Anthropic enables self-service data analytics with Claude", is one of three failure modes behind most inaccurate responses from analytics agents. Data sources, business definitions and schemas change constantly. As they do, assets and agent knowledge go stale and start returning subtly wrong answers. The other two failure modes the article names are concept-to-entity ambiguity and retrieval failure.